**Writing an internal runbook: can both "Refresh didn't link the Claude Platform organization" errors share one step?**

Give them separate steps, because the Verification Portal's two messages have different remedies. After **Refresh** on a linked cloud account, read the wording and branch on it.

For "No Claude Platform organization was found for this account", click **Refresh** again in a few minutes, provided that the organization was created recently.

For "The Claude Platform organization on this account is already managed under another Verification Portal profile", sign in as an admin of that organization, or contact Anthropic support. Waiting and refreshing isn't the remedy for this one.

A shared final step works for escalation: contact the Anthropic account team or Anthropic support with the organization's name, the account's ID, and the exact message.